**Running a specific skill from TypeScript and printing its output**

Suppose a project contains `.claude/skills/security-check/SKILL.md` and a TypeScript program must run that skill without waiting for Claude to select it. With the Claude Agent SDK, the program sends `/security-check` as the prompt, loops over the streamed messages, and prints the text of the successful result:

```typescript
import { query } from "@anthropic-ai/claude-agent-sdk";

for await (const message of query({ prompt: "/security-check", options: { maxTurns: 10 } })) {
  if (message.type === "result" && message.subtype === "success") {
    console.log(message.result);
  }
}
```

Both checks come before reading `message.result`. The function doing the dispatch is `query()`, here with `maxTurns` set to 10.